**Can I tell the summarizer what to keep? I don't want my Ruby agent to lose the URLs it found.**

You can. In the Anthropic Ruby SDK's beta tool runner, `#compact_before_next_turn` accepts the same config as the `compaction:` param of `messages.create`, including your own summarization instructions. The runner must be created with `betas: ["compact-2026-09-04"]`.

```ruby
runner.compact_before_next_turn({type: :summarize, instructions: "Keep the page URLs found so far."})
```

Pending compactions don't stack. Should you call the method again before the scheduled compaction has run, the new call replaces the pending one, so the instructions from the latest call are the ones in effect.